**A cron entry that runs my Claude classification script is enough, right? Only webhook setups need a real service.**

No, the requirement covers both designs. A ticket routing script built on Claude has to be wrapped in a service before it joins your support workflow. With the push-based design, the support ticket system sends webhook events, and the service is what receives them, classifies the intent and routes the ticket. With the pull-based design, your code collects the latest tickets on a schedule and routes them at pull time, and that script needs the service wrapper too. Going pull-based gets you an easier implementation, but it does not remove the wrapping step, so put it in your plan whichever way you go.